An account manager handling dozens of merchants needed to know which of them were struggling and where new business might come from. Getting that picture meant building dashboards by hand over several days.

PayPal's account management teams use a platform called AMOS for this work. AMOS stands for Account Management Operating System, and it is an AI-powered analytics platform built on Claude. According to the PayPal case study on claude.com, the teams use it to get portfolio insights, merchant health diagnostics, and pipeline intelligence in minutes instead of days. AMOS replaces manual dashboarding with conversational access to live data, so PayPal account managers ask for what they need in conversation rather than assembling a dashboard first.